Every time a shopper opens the help chat on a furniture store's site, the TypeScript request handler defines the assistant from scratch and then starts the conversation. The developer notices that each visit produces another agent ID.

In Claude Managed Agents (under `client.beta` in the TypeScript SDK), an agent is a persistent, reusable and versioned object, so one definition can serve every shopper. The developer should create it once, store the ID that `agents.create` returns, and pass that ID to each later `sessions.create`. In production, the create call belongs in setup and stays out of the request path.

```typescript
// Setup, run once: store agent.id
const agent = await client.beta.agents.create({
  name: "Store Helper",
  model: "claude-opus-5-6",
});

// Request path: reuse the stored IDs
const session = await client.beta.sessions.create({
  agent: storedAgentId,
  environment_id: storedEnvironmentId,
});
```

Here `storedAgentId` and `storedEnvironmentId` are the values saved during setup.